Tomás is making a game-show app for company parties held over Zoom. He wants contestant tiles to slide across the screen when someone wins a round, and he is deciding how to schedule the steps of that motion.

The Zoom plugin in Anthropic's knowledge-work-plugins repository has a list of performance tips for immersive mode, the Zoom Apps SDK Layers API view in which an app takes over the meeting's video area and positions participant feeds, backgrounds and web content. Its advice on motion is to use `requestAnimationFrame` for animations. For Tomás, the sliding tiles would be driven by `requestAnimationFrame`, with the participant's position set through `zoomSdk.drawParticipant`, whose `x`, `y`, `width` and `height` values control where the feed appears. The tip sits among performance tips that also advise minimizing `drawImage` calls and keeping `zIndex` values low.